**Q: Headless Claude Code run finished. Nobody saw it. What do I look at to verify it?**

Check two things: the run's JSON result and its exit code. Those are how headless Claude Code runs should be verified.

A run that nobody watched, such as a job that fired in continuous integration with no one in the loop, needs a real check, because you have to reconstruct what happened after the fact. The JSON result and exit code are one part of that check. The other parts are reading `git diff` yourself, turning the tests into a hook that gates the turn so Claude can't skip them, and having a fresh session or sub-agent review anything that matters.